Race results are what a running-club app needs, and its TypeScript agent exports them from timing companies' websites. The export succeeds, but the developer can't find the saved file's location in what the toolset reports.

In the browser toolset (beta, Python and TypeScript SDKs), downloads appear in the state report, the account of changes in the browser. The SDK includes a download's `path` there only when two conditions hold: the file policy's `exposeDownloadPaths` (Python: `expose_download_paths`) is true, and the file is inside the download directory.

```typescript
import { BetaNodeFilePolicy } from "@anthropic-ai/sdk/helpers/beta/toolsets/node";

const filePolicy = new BetaNodeFilePolicy({
  uploadRoots: ["/task/uploads"],
  downloadDir: "/task/downloads",
  exposeDownloadPaths: true
});
```

If the option is true and `path` is still absent, check that the browser saves into `downloadDir`. Leave it `false` to keep paths out of the report. Either way, don't read a downloaded file into the conversation, or run it, until a person decides to.